**Building a tracing dashboard for Claude Managed Agents. Full list of observability events?**

There are five, all prefixed `span.`. Span events in Managed Agents (beta) are markers placed around activity so you can track timing and usage.

| Event | Meaning |
| --- | --- |
| `span.model_request_start` | A model inference call began. |
| `span.model_request_end` | The call completed; `model_usage` has token counts. |
| `span.outcome_evaluation_start` | Outcome evaluation began. |
| `span.outcome_evaluation_ongoing` | Heartbeat while evaluation is under way. |
| `span.outcome_evaluation_end` | One evaluation cycle completed. |

The first two cover model calls. The last three concern outcomes, which you define for the agent to work toward with a `user.define_outcome` event. An end event whose result is `needs_revision` is followed by another evaluation cycle.